A self-service kiosk at a museum answers visitor questions through the Claude API. One afternoon the network drops and the Java application crashes with a stack trace. The developer is surprised, because the compiler never asked him to catch anything around `client.messages().create(params)`.

The compiler stayed quiet because exceptions from the Anthropic Java SDK are unchecked, meaning Java doesn't force a `catch` or a `throws` declaration for them. When a request fails, the SDK throws a subclass of `AnthropicException`. Causes include a connection failure, as at the kiosk, and an error response from the API. Catching the parent class covers both:

```java
try {
    Message message = client.messages().create(params);
} catch (AnthropicException e) {
    System.out.println("The guide is unavailable right now.");
}
```

In this code, `client` is an `AnthropicClient` and `params` is the `MessageCreateParams` for the visitor's question.